A concrete design brief reliably overrides the cream-and-serif default of Claude Opus 4.8, because the model follows explicit specs precisely. Such a brief states the visual direction, an exact hex palette, typography, corner radius, layout sections, and button hover transitions. These lines come from a sample brief for a supplement brand's landing page:

```text
Use 4px corner radius consistently across cards, buttons, inputs, and media frames.

Color palette should stay within this range:
#E9ECEC, #C9D2D4, #8C9A9E, #44545B, #11171B.
```